**Q: We're moving Claude Code's self-hosted Agent Proxy from a Linux VM to Kubernetes. Is there a separate container configuration I need to learn?**

No, you reuse the VM setup. The self-hosted Agent Proxy (in public beta) is the proxy that your runners and their Claude Code sessions go through. In a Kubernetes pod, it uses the command and settings from the proxy's example systemd service file for a VM. Run them as the proxy's non-root user, and give the pod the files that the proxy reads.

Choose a pod only if, apart from the cluster's own controllers and administrators, nothing else can read the proxy's secrets and nothing else can change it. If you can't confirm both conditions, stay on a VM and don't place the Agent Proxy key in that cluster.